**Timeline: How the National Domestic Workers Alliance Arrived at Ask Aya**

Ask Aya is an AI support tool for nannies, house cleaners, and home care workers, built on Claude by the National Domestic Workers Alliance (NDWA). The stages below follow the account that NDWA leaders gave in a Q&A with Anthropic.

**At the outset.** Co-founder and President Ai-jen Poo said that NDWA was not sure in the beginning that its solution would be AI. It ran a discovery process with a thousand workers to hone in on the problem to solve.

**Nearly two years before the interview.** A cohort of members from NDWA's home care council traveled to San Francisco to meet technology leaders, bringing questions about the opportunities and harms of AI for domestic work. Chief Strategy and Impact Officer Alistair Stephenson said that NDWA went through research, worker organizing, and governance instead of presupposing AI as "some kind of silver bullet."

**At the national assembly.** NDWA ratified the core principles that came out of that process. AI must enhance and not degrade the quality of work, human-centered care must stay at the heart of everything, and AI must protect worker privacy, be opt-in, and be worker-governed.

**After governance said yes to exploring AI.** Privacy and security of user data came first, according to senior director of product Laura Liibbe. NDWA has a zero data retention policy with Anthropic, deletes user conversation data after seven days, avoids collecting information it does not need, such as legal status, and built admin role limitations into the platform's foundation.

**From the beginning of the tool.** Workers trained the AI, Poo said. They also helped shape the questions tested and picked the logo and name.

**Beta testing.** The Q&A reported that 93% of beta testers acted on Ask Aya's advice and 25% negotiated increases in compensation.